Editors using a video captioning tool press a button to fix the capitalization of one caption line, then wait longer than seems reasonable. The developer had wired up a small formatting function for Claude to call, so every fix goes out to Claude, back to the app and out to Claude again.

A tool call on the Claude API always has a latency cost, because each one adds at least one extra round trip. With a client-executed tool, Claude returns a `tool_use` block, the app runs the function, and a further request carries the `tool_result` block before Claude continues. When the task is lightweight and the response trivial, that overhead can exceed the work itself.

One caption line is such a task, so the tool should be skipped. The developer removes it from the request, sends the line with an instruction, and uses the text that Claude returns.